An admin in Claude Enterprise won't find the setting for creating and using skills attached to an individual group, because it applies across the whole organization and sits above groups. Finer control over people comes from custom roles. To determine who may build skills, the admin uses a role's Create skills capability; to determine who may pass them on, the admin uses that role's sharing capabilities.